**Questions and answers: what happens when `/employment-legal:leave-tracker` runs**

*Where does this command come from?*
It invokes `leave-tracker`, a skill for employee leave deadlines in the Employment Counsel plugin (`employment-legal`) of Anthropic's GitHub repository anthropics/claude-for-legal.

*Does the attorney need to pass a name, a date range or a file?*
No arguments are needed or taken. The skill's argument hint reads "[no arguments — works from HRIS or leave-register.yaml]". An HRIS is a human resources information system, and `leave-register.yaml` is a file in the plugin's configuration folder.

*What does Claude do first?*
The opening instruction tells Claude to load the `leave-tracker` agent and run the full workflow.

*What if there is no leave data to read?*
The skill has a fallback that applies only when two conditions both hold: no HRIS is connected, and there is no file at this path.

```
~/.claude/plugins/config/claude-for-legal/employment-legal/leave-register.yaml
```

In that case Claude is told to prompt the attorney to upload a leave spreadsheet or to use `/employment-legal:log-leave` to add entries. Either a connected HRIS or an existing register is enough for the skill to work from.

*Will the result be a dashboard of every leave?*
It will not, because the skill is explicitly not a status board. Alerts are raised only for leaves that require action, and they tell the attorney what needs doing and why. Leaves that are clean still appear, but each one gets a one-line summary.